Beside the sales trend in the report from Anthropic's business-pulse skill, an owner who advertises on TikTok can see what was spent on ads, what results came back and the cost per result. The comparison sets the most recent 7 days against the 7 days before them. This requires a connected TikTok Ads account, from which the Small Business plugin's skill pulls the numbers through TikTok reporting with `report_integrated_get`.